**Q: I like short function names, so I called my Slack lookup tool `query_slack`. A teammate wants `search_slack_messages`. Does it make any difference to an agent built on the Claude Agent SDK?**

Your teammate's version is the better choice if the agent relies on tool search, the SDK feature that loads tool definitions on demand instead of placing all of them in context upfront. Searches are matched against tool names and descriptions, and a descriptive name like `search_slack_messages` surfaces for a wider range of requests than `query_slack` does. The longer name states both the action and what the tool acts on. A search returns up to five of the most relevant tools by default, so a name that matches more requests gives the tool more chances to be loaded.